**Q: I've got two ideas: a different way for clients to discover MCP tools, and some new labels for resources. Since there's a group for tool annotations, can I just bring both there?**

Probably neither fits, unless it connects to tool annotations. The MCP Tool Annotations Interest Group excludes changes to tool discovery, invocation or lifecycle that have no relation to annotations, so a pure discovery redesign is outside its scope. Resource annotations are a related topic, but resource-level annotation work is tracked separately. The exception is a resource-level idea that directly intersects with the design of tool annotations, which the group can take up. Check each idea for a real link to Model Context Protocol tool annotations before raising it there.